**What exactly counts as a "session" in Claude Code, and where on disk does the conversation go?**

A session is one conversation, tied to the directory you're currently in. Every session gets an independent context window, so two sessions don't draw on a common one, even when you have both going at once in different terminals. For the on-disk part, Claude Code keeps each session's transcript under this path:

```
~/.claude/projects/
```

Look in that location, under your home directory, when you need the record of a past conversation.